**How is the work divided up among the agents in Anthropic's Research Desk workshop, and what language is it written in?**

You chat with one agent, the head of research. It staffs the desk by dispatching one filing analyst for each stock ticker, and it does so through a custom tool that the app's own server fulfils. Every analyst then delegates to sub-agent specialists, is graded by an outcome rubric, and records what it learned in a memory store shared across the desk.

The Research Desk app, found in anthropics/cwc-workshops and built on Claude Managed Agents, is written in Next.js and TypeScript. The only Python anywhere in the system is the `edgartools` package for reading SEC filings, and it runs inside the agents' sandbox.